**Q: I added `Grep(docs/**)` to my deny list in Claude Code. No error, but Claude still greps through `docs`. Is this a bug?**

It's expected behavior. Claude Code evaluates file permissions against two kinds of path rule, `Edit(path)` and `Read(path)`. A rule that gives a path other than `*` to `Write`, `NotebookEdit`, the legacy `MultiEdit`, `Glob` or `Grep` is accepted without complaint, but Claude Code never matches a read, search or edit against it. Your `Grep(docs/**)` deny rule loads and then does nothing.

Replace it with a `Read` rule, which Claude makes a best-effort attempt to apply to built-in reading tools such as Grep and Glob:

```json
{
  "permissions": {
    "deny": ["Read(docs/**)"]
  }
}
```

For the file-writing tools, the working equivalent is an `Edit` rule.